A product manager at a fitness coaching startup is writing requirements for a Windows app where trainers run live classes. Members keep asking to rewatch classes, so she asks her engineer where saved classes would live and how much the app could control.

The engineer's answer comes from the cloud recording example for the Zoom Video SDK for Windows, part of the partner-built Zoom plugin in Anthropic's knowledge-work-plugins repository. According to that example, cloud recording saves session recordings to Zoom's cloud storage.

Three features are listed. The app can start and stop recording programmatically, so its own code decides when a class is captured. The SDK supports recording consent handling. It also sends recording status notifications, so the app learns when a recording has started, stopped, or paused and can reflect that in its interface.